**Does the whole session freeze while one tool call waits for permission in Claude Managed Agents, or only that call?**

That depends on whether async tools are involved. Normally, when a call evaluates to `ask` (its tool-use event has `evaluated_permission === 'ask'`), the session goes idle and waits for the client to send a `user.tool_confirmation`. With async tools, only that call waits, and the session's idle might never arrive.

Approval logic should therefore be triggered by the tool-use event, not by `session.status_idle`. Watch `agent.tool_use`, `agent.mcp_tool_use` and `agent.custom_tool_use` for `evaluated_permission === 'ask'` and respond when one appears. Code that holds off until it sees an idle status can leave an async call unanswered.